A developer at an orchestra's administrative office has deployed a service that should refuse Claude requests outside office hours, yet she can't connect it from her own claude.ai account. She needs to tell an administrator exactly what to do.

The feature is Inference hooks, available only to Claude Enterprise organizations. Configuring it requires the `organization:manage` permission, which only the Owner and Primary owner roles hold. Her note lists five jobs:

1. Allow Inference hooks for the organization.
2. Set up and test the AI security server, which is her HTTPS service that returns allow or deny verdicts.
3. Choose what to check: **Check prompts and tool calls** is on by default, `tool_call` events also need **Validate tool calls**, and **Check files** enables file checks, which are in beta.
4. Choose how failures are handled.
5. Enforce verdicts.